A reviewer opens a pull request with a failing compatibility check, then sees that the author renamed a field and carefully converts everyone's stored data, with tests to prove it. Should she block it? REVIEW.md in anthropics/terraform-provider-anthropic allows two cases: an error moved from apply to plan, and a break that comes with a state migration. For either case, with its conditions shown to hold, she files no finding for the change itself. She leaves a note that does not block, stating three things: which case it is, what the pull request shows for each condition, and which of the `breaking-changes` job's findings it accounts for. The last item matters because that CI job knows nothing of the two cases and has no allowlist, so it is often red on them. Any finding left over gets reported.